A veterinary clinic's software vendor has a dozen ideas for a Claude-powered front-desk assistant and can't tell which need engineering beyond a prompt.

On the Claude API the question is whether a feature needs tool use, where the application describes operations in a schema, Claude emits a structured request to call one, and the application's code or Anthropic's servers run it. Tool use fits when the task needs something the model can't do from text alone. Four kinds of need qualify:

- Actions with side effects, such as updating a pet's record.
- Fresh or external data, such as today's open appointments.
- Structured outputs with a guaranteed shape, such as a JSON intake object with set fields.
- Calls into existing systems, such as the clinic's database or internal API.

Summarizing a pasted care leaflet falls outside all four, since Claude can do that without a tool round trip.